Reddit response workflows that took LegalZoom 48 hours dropped to under 30 minutes. At Carta, top-of-funnel articles per quarter rose from 5 to 20, which is a 300% content velocity increase, and pages built on the platform reached a 75% citation rate. Chime tripled its citations while spending 89% less time creating content. All three companies got these results on AirOps, a platform powered by Claude, according to the AirOps case study that Anthropic published.